**Add**, on the plugins page at claude.ai/customize/plugins, offers two ways to make your own Claude plugin, a package of skills, MCP connectors, commands and agents. **Create with Claude** starts a conversation in which Claude builds the plugin with you. **Create a plugin** opens an editor where you write the plugin's files directly. Separately, a plugin can be built as a folder for other people to install.